A landscaping group expects to spin off its irrigation division next year. The developer of an internal planting-plan assistant proposes using the division's bucket for now and pointing it at a different Claude Console organization after the split.

That plan conflicts with how Enterprise Frontier Safeguards (EFS), a beta offering on Claude Platform, handles customer-owned storage. Once a workspace uses your bucket, the bucket is tied to that workspace's organization, and you should treat the tie as permanent.

The decision therefore comes before the save. The developer should choose a bucket that can stay with this organization, confirm that it passed **Test setup**, and only then select it under **Sealed Safety Data storage**, the setting for encrypted prompts, responses, and model reasoning. For a Google Cloud Storage bucket, also read the guidance titled "Use your Cloud Storage bucket in a workspace" before saving.